Matching group activity figures to the spend-limits API needs an identifier that both sides spell alike. In the Claude API, List User Activity (`GET /v1/organizations/analytics/users`, beta, for Claude Enterprise organizations with a `read:analytics` key) labels each aggregated row with the tagged `rbac_group_...` form that the spend-limits API uses for RBAC (role-based access control) groups. The label is the `rbac_group_id` field. It shows up only after a request sets `group_by[]=rbac_group_id`, so ordinary per-member rows do not carry it.